Two timing puzzles stop Amara, a product engineer, late in an agent workshop. A conversation she began earlier has no access to the team's history, and a report that the agent just wrote is missing from her file listing.

The notes for Claude Code in "Ship Your First Managed Agent" (anthropics/cwc-workshops) explain both behaviours of Claude Managed Agents.

Memory stores, which in this workshop hold team history and the agent's own notebook, attach when a session is created, not afterwards. Amara's older session cannot gain one, so she needs a new session. In the workshop the memory resources are added in `start_session()`.

Files that the agent writes under `/mnt/session/outputs/` can be found with:

```python
files.list(scope_id=session_id)
```

According to the notes, they appear there a few seconds after the turn ends. If Amara looks immediately, she should wait briefly and list again.